**Q: New to Claude Code config here. Where does `customHeadersHelper` go, what do I put in it, and can company settings override mine?**

This key names a command that generates extra HTTP headers, and it needs Claude Code v2.1.341 or later. It's unset by default. The value is a string, either an absolute executable path or a shell command line:

```json
{
  "customHeadersHelper": "/usr/local/bin/gateway-headers.sh"
}
```

Put it in user settings (`~/.claude/settings.json`) or in managed settings, the ones your organization deploys.

Company settings can switch yours off: if managed settings set `ANTHROPIC_CUSTOM_HEADERS`, Claude Code ignores `customHeadersHelper` outside managed settings. For administrators, a command set in the same managed settings file or MDM policy as `forceLoginGatewayUrl` takes precedence over server-managed settings.